**New to this. The sample KMS key policy for CMEK on Claude Platform on AWS wants a "compartment ID". Where do I get one?**

The compartment ID is a value belonging to the workspace that will use your customer-managed encryption key (CMEK), and you can look it up in two ways.

In the Claude Console:

1. Open the Data retention page at `https://platform.claude.com/data-controls/retention`.
2. Select the workspace from the dropdown menu at the top.
3. Copy **Compartment ID** under **Encryption key**.

Through the API, the Get Workspace endpoint returns the same value in the `compartment_id` field. Put it in the sample policy in place of `<COMPARTMENT_UUID>`. The workspace ID, which starts with `wrkspc_`, is a different identifier.